**Q: Our finance team looks for "Standard" and "Premium" in the Claude billing line items. Will those names still be there after the seat migration?**

They won't. After Anthropic migrates your Claude Enterprise organization from Standard and Premium seats, billing line items carry the new seat type name, "Claude Enterprise". Tell finance to expect that one name in place of the two old tiers. The new seat also has its usage billed at API sticker price. To confirm that the quantity is right after the conversion, an admin can open Organization settings → Billing and check that the number of Claude Enterprise seats matches what the company expects.